Claude Haiku 5.5 charges five times more per million tokens (MTok) when a prompt exceeds 100,000 tokens, and the increase applies to prompt caching rates as well as to input and output.

| Price per MTok | Up to 100,000 tokens | Over 100,000 tokens |
| --- | --- | --- |
| Base input | $0.10 | $0.50 |
| 5-minute cache writes | $0.125 | $0.625 |
| 1-hour cache writes | $0.20 | $1 |
| Cache hits and refreshes | $0.01 | $0.05 |
| Output | $0.50 | $2.50 |